A team lead at a publishing house wants everyone's pre-coding write-ups to look alike, and asks what headings to use. Anthropic's AI-native SDLC playbook shows a sample `plan.md`, the implementation plan approved in Claude Code plan mode, written for an example claims status feature. It has four sections: "Files that change," "Order of work," "Risks," and "Proof."

```
# Plan: claims status self-service (from intent.md 2026-06-02)

## Files that change
portal/src/claims/StatusPanel.tsx (new), claims-api/routes/status.py,
claims-api/tests/test_status.py

## Order of work
1. Add the status endpoint behind existing auth.
2. Panel against the endpoint.
3. Wire into the portal nav.

## Risks
The claims-core API rate-limits at 50 rps; the panel must cache.

## Proof
test_status.py covers the four claim states; screenshot matches the
approved mock.
```

"Proof" lists the tests and checks that show the change works. The title line points back to `intent.md`, the file that recorded the original idea.